A patent-search agent tends to explore one prior-art lead after another. Its developer wants Claude to work to a stated allowance, and so far has tried writing "you have limited room, be brief" into the prompt. The agent does not run on Claude Sonnet 4.5 or Claude Haiku 4.5.

On Claude Platform, the feature for giving a model an explicit budget is task budgets. Two conditions apply: task budgets are in beta, and they must be used on a model that supports them, so the developer should confirm that the agent's model is a supported one first.

Task budgets are separate from context awareness, in which the Claude API automatically injects tags so that a model can track its remaining context window. Only Claude Sonnet 4.5 and Claude Haiku 4.5 receive those tags, so the patent agent gets none.